# Worked example: an A4 scan from 1075×1520 to normalized coordinates with the Claude API (Python)

An A4 page scanned at 130 DPI measures 1075×1520, and it is going to a Claude model on the standard resolution tier (1,568 px edge limit, 1,568 visual tokens). Anthropic's reference helper predicts the size Claude resizes to before padding:

```python
import math

def resized_size(width, height, max_edge=1568, max_tokens=1568):
    def fits(w, h):
        return (
            math.ceil(w / 28) * 28 <= max_edge
            and math.ceil(h / 28) * 28 <= max_edge
            and math.ceil(w / 28) * math.ceil(h / 28) <= max_tokens
        )

    if fits(width, height):
        return (width, height)
    if height > width:
        resized_h, resized_w = resized_size(height, width, max_edge, max_tokens)
        return (resized_w, resized_h)

    aspect_ratio = width / height
    lo, hi = 1, width
    while lo + 1 < hi:
        mid = (lo + hi) // 2
        if fits(mid, max(round(mid / aspect_ratio), 1)):
            lo = mid
        else:
            hi = mid
    return (lo, max(round(lo / aspect_ratio), 1))
```

**Fit test.** Both edges pass, but at one token per 28x28 patch the scan costs 39 × 55 = 2145 tokens. A fitting image would come back unchanged; this one triggers the binary search on the long edge.

**Result.** `resized_size(1075, 1520)` gives `(924, 1307)`, the largest aspect-preserving fit, at 33 × 47 = 1551 tokens. Pillow applies it with `image.resize(resized_size(*image.size))`.

**Counting.** The Token counting endpoint can estimate the cost, working from dimensions without full processing. A successful count is no proof that the Messages API's request limits are met.

**Coordinates.** The prompt asks explicitly for pixel coordinates. Suppose Claude answers (462, 653.5). That point applies directly to the 924×1307 file. Three divisors are at hand for normalizing:

| Divisor | Result | Correct? |
|---|---|---|
| Sent, 924×1307 | (0.5, 0.5) | Yes |
| Padded, 924×1316 | (0.5, about 0.497) | No |
| Original, 1075×1520 | (about 0.43, about 0.43) | No |